**Do I need to define a separate agent for each webhook provider in the claude-quickstarts self-hosted sandboxes?**

No. In the anthropics/claude-quickstarts repository, the five webhook-started providers (`cloudflare-containers/`, `cloudflare-worker/`, `daytona/`, `modal/` and `vercel/`) all run the same demo agent against the same self-hosted environment. Both resources are declared a single time, in `managed-agents/self-hosted-sandboxes/webhook-demo/`. You create the agent and the environment from that directory, and then you move on to the README of whichever provider you are deploying, which explains how to connect it to the environment and start a test session.